**What unit is the budget amount in?**

*New to Claude Managed Agents. If I put `"125"` as the budget amount, have I just allowed $125?*

You have allowed $1.25 USD. In Claude Managed Agents (beta), a budget's `max_list_cost.amount` counts US cents, so `"125"` is one dollar and twenty-five cents and `"500"` is $5. To cap spend at $125, write `"12500"`.

Two format rules apply. The value is a whole number of cents, and it is written as a string, in quotes. The field's spelling varies by SDK: it is `maxListCost.amount` in Java and PHP, and `MaxListCost.Amount` in C# and Go.